**Q: The connection to my Claude Managed Agents event stream dropped on flaky office wifi. What should a robust client account for beyond printing whatever arrives?**

Reconnecting is a recognized part of working with the event stream, and it comes paired with deduplication: design the client to reconnect and also to drop events that it has already handled. Three other concerns belong on the same checklist. The stream carries several event types, so your handler needs to tell them apart. Claude Managed Agents has a stream-first ordering that your client should follow. There are also steering patterns, which are the ways of directing the agent's work through events. A client that covers event types, ordering, reconnect with dedupe, and steering has addressed the main topics of Managed Agents streaming.